Self-hosted Claude Managed Agents is not opened by a setting that you switch on yourself. Access is requested through your Anthropic account team. Someone who belongs to a Claude Console organization that already has access follows a shorter path: sign in to the Claude Console at https://platform.claude.com and switch to that organization.